**`managed-agents-2026-04-01` on Archive Environment requests (Claude API)**

`managed-agents-2026-04-01` is the value that Anthropic's example requests put in the `anthropic-beta` header when calling Archive Environment, the beta Claude API endpoint `POST /v1/environments/{environment_id}/archive`. It is paired with an `anthropic-version` header of `2026-10-21`. The same pair appears in the examples for api.anthropic.com, Claude Platform on AWS and Google Cloud (Anthropic managed).

```bash
-H 'anthropic-version: 2026-10-21' \
-H 'anthropic-beta: managed-agents-2026-04-01'
```